A Claude skill is a packaged approach to a task, and it isn't tied to the place where it was made. Once created, it is available in any conversation, which includes regular chats and chats inside Projects, Claude's workspaces for accumulated context. The skill activates automatically when the user references it, regardless of where they are working. Skills are offered on Free, Pro, Max, Ultra, Team and Enterprise plans, with Code execution and file creation turned on.